**What happens when Rocket Money's Rowan starts contacting other companies in huge volumes?**

Aaron Dignan, VP of Product & AI at Rocket Money, addressed this in a Q&A with Anthropic. Rowan is Rocket Money's financial assistant, built on Claude and reached by text message. Dignan said that once Rowan starts taking action at scale, different possibilities open up. He offered a hypothetical: if Rocket Money's agent were going to call some company's line 30,000 times a day, then at some point the best move would be to agree to handle it at the API layer and do the work programmatically on behalf of users. The 30,000 figure illustrates his argument and is not a reported call volume.